**Deleting a Claude file on Microsoft Foundry**

*Q: My team reaches Claude through Microsoft Foundry. I copied a delete command that uses `Authorization: Bearer` against api.anthropic.com. What does the Foundry version look like?*

A: That command is for the direct Claude API. The Delete File request on Microsoft Foundry changes both the URL and the credential header:

```bash
curl https://$ANTHROPIC_FOUNDRY_RESOURCE.services.ai.azure.com/anthropic/v1/files/$FILE_ID \
    -X DELETE \
    -H 'anthropic-version: 2026-10-21' \
    -H "api-key: $ANTHROPIC_FOUNDRY_API_KEY"
```

The host begins with your Foundry resource name, held here in `ANTHROPIC_FOUNDRY_RESOURCE`, followed by `.services.ai.azure.com`. The path adds an `/anthropic` prefix before `/v1/files/$FILE_ID`. Your Foundry key goes in an `api-key` header, in place of the bearer token. The `-X DELETE` flag and the `anthropic-version: 2026-10-21` header match the command you copied.